Who will generate the CA, you or the chart? That question separates the two install paths for Claude Platform MCP tunnels (research preview) on Helm. Doing it yourself also means producing the server certificate, retrieving the tunnel token from the Claude Console, registering the CA there and loading the results into the cluster as Secrets, which is the manual path. Leaving it to the chart means its setup component does the token fetch, certificate generation, CA registration and Secret storage. That recommended option is programmatic access, and it requires a Workload Identity Federation rule scoped to `workspace:manage_tunnels`.